**Q: I've retried this Claude Fable 5.2 request five times with backoff and still get the error below. Is it transient?**

```text
messages.5.content.0: Invalid `signature` in `thinking` block. The block is bound to a different conversation.
```

No, and resending the same request body won't clear it. This 400 error is a failed prefix check: `system`, `tools` or an earlier message changed mid-conversation, and a thinking block that follows the change was sent back.

The full error message offers two ways forward. You can remove the block, or set `thinking.block_binding.prefix_mismatch_behavior` to `"drop_block"`, which requires the value `thinking-binding-controls-2026-08-01` in the `anthropic-beta` header. Use `"drop_block"` only as a stopgap while you fix the edit, since dropping blocks can raise output tokens.